**Worked example: recording other coverage for a Medicaid member**

Suppose Claude is onboarding a Medicaid managed care organization (MCO) into the fraud-detection skill from Anthropic's anthropics/healthcare repository. The payer supplies a file of known other coverage, called its COB/TPL file (coordination of benefits and third-party liability). One member in that file also has Medicare coverage during part of the period the MCO covers.

First comes the primary record. The canonical `enrollment` table keeps one row per contiguous coverage span, with the columns `bene_id`, `plan_id`, `program`, `enrolled_state`, `effective_from`, `effective_to` and `term_reason`. Because `program` is constant per payer feed and equals the payer's line of business, the MCO's own span for this member carries `medicaid`. A feed from a Medicare Advantage (MA) plan would carry `medicare` instead.

Next comes the other coverage. The LOAD-CLAIMS.md guide tells Claude to ingest it as an additional `enrollment` row that carries the other payer's `program`, and it says not to create a `cob` table. The member ends up with two rows:

| Row | `bene_id` | `program` | Date range |
|---|---|---|---|
| Primary span | the member's ID | `medicaid` | the MCO's coverage period |
| Other coverage | the same ID | `medicare` | overlaps the primary span |

The second row is what detector D21 scans for. It counts as the other-coverage record because three conditions hold together: the `bene_id` matches, its `[effective_from, effective_to]` range overlaps the primary span, and its `program` differs. This is how the skill encodes COB/TPL inside `enrollment` without a separate table.